The author of a cross-platform desktop app already confines its subprocesses on macOS and Linux. He wants Windows too, with a setup button inside the app, and he wants a clear failure if a user skipped setup.

Anthropic Sandbox Runtime (srt) covers both needs in its alpha Windows support. Once the Windows install has run, `SandboxManager.initialize()` and the `srt` command-line tool work as they do on other platforms. On Windows, `initialize()` checks that the `srt-sandbox` account and the Windows Filtering Platform (WFP) fence that restricts its network traffic are live, and fails with an actionable error if they are not.

For the setup button, the library exports `installWindowsSandbox()` and `uninstallWindowsSandbox()`, which install and uninstall from code.